**Q: Do thread events mirror session events in Managed Agents? I was going to reuse `/events/stream` and `send` for a single thread.**

They differ in exactly those two places. In the Anthropic Python SDK, the beta resource `client.beta.sessions.threads.events` has only `list` and `stream`. There is no `send`; that method belongs to `client.beta.sessions.events`.

`list(thread_id, *, session_id, **params)` does follow the expected pattern, with GET `/v1/sessions/{session_id}/threads/{thread_id}/events`. The stream path drops the `events` segment: `stream(thread_id, *, session_id, **params)` calls GET `/v1/sessions/{session_id}/threads/{thread_id}/stream`, not `.../events/stream`, and returns `BetaManagedAgentsStreamSessionThreadEvents`.

```python
events = client.beta.sessions.threads.events.list(thread_id, session_id=session_id)
stream = client.beta.sessions.threads.events.stream(thread_id, session_id=session_id)
```